Screening the records a CRM search returned has to wait until those records are sent back to Claude. With Inference hooks, a Claude Enterprise feature, the AI security server first sees the call's arguments in a tool call frame, and the output can appear only afterward, possibly as a placeholder or not at all. Claude Code and Cowork can put a result that lands while Claude is busy elsewhere into a `user` message's `text` block. The usual place to look is a `tool_result` block in a later prompt frame, the request carrying the transcript.